Some Claude requests made for a linked customer still have to go out under your own credential. Imagine an app on Claude Platform Linked billing (beta) that authenticates ordinary `/v1/messages` calls with each customer's OAuth access token. If one request needs billable code execution, the customer can't be billed for it, and the token is the wrong credential. Route that request through your operator service account.